Events in the `workflow_run.*` family are a client's view of a dynamic workflow run in Claude Managed Agents (beta). They arrive on the stream of the primary thread, and listing the session's events returns them as well. The workflow that the agent wrote isn't shown, and neither are the agent's calls that start and manage runs. No webhooks exist for these events, so `workflow_run.phase_started`, `workflow_run.status_ended` and the rest must be read from the stream or the event list.